**Q: The MCP tool-calling-in-sampling proposal added streaming too, right? My server's requests run long and I want partial output.**

No, it didn't. SEP-1577 (Sampling With Tools, created 2025-09-30) left streaming out of scope and listed it only as a possible follow-up. Sampling is the Model Context Protocol feature in which a server asks the client for a model completion through `sampling/createMessage`, and the SEP's subject was adding tool calling to that request.

The proposal recognized your situation: it said streaming could be important for some longer-running use cases, or when latency matters. It also said streamed sampling would work better alongside streaming support in MCP tools. Since SEP-1577 doesn't reflect protocol changes made after it was finalized, check the current MCP specification and changelog for anything added later.